Radio spots must fit a thirty-second slot, something the builder of a Claude-powered ad-script writer notices four rounds into tuning. He tallies word counts in a notebook cell and finds that the shorter-running variant, not the top scorer, is the one he would ship.

During an eval hill-climb, where a Claude app is improved round by round against a fixed eval, a newly computed metric that changes the pick must be folded in before any recommendation. The order is fixed:

1. Add the metric to the eval runner's grader so every result row carries it.
2. Declare it in `_state.json` under `metrics`.
3. Re-grade the existing variants in place, so old and new rounds are compared on equal terms.
4. Rebuild the report and the status table.

He recommends the shorter variant only after all four steps are done.